The parts desk at an elevator maintenance firm wants a long-running Claude agent that looks up components only on manufacturers' websites. The developer has settled on Managed Agents and now has to pick where to run it.

Limiting an agent's web tools to chosen hosts is done with web domain restrictions: `allowed_domains` or `blocked_domains` on the agent toolset's `web_search` and `web_fetch` entries. Through Managed Agents, three platforms offer this: the Claude API, Claude Platform on AWS, and Claude Models on Google Cloud (Anthropic managed). On each one it is in Beta for all models and requires the `managed-agents-2026-04-01` beta header.

Microsoft Foundry and Claude Models on Google Cloud (Google managed) list only the Messages API for this feature. If the firm were tied to either of those, the developer would set the same fields on the tool in a Messages API request, where the status is Available.